`src/lib/` and `examples/` are two directories in the anthropic-sdk-typescript repository whose contents the code generator will never modify. Most of the Anthropic SDK for TypeScript is generated code, and the CONTRIBUTING.md file names these two directories as left untouched. It adds that files in `examples/` can be freely edited or added to.